A third issue in an In Progress column whose WIP (work in progress) limit is 2 should make Canopy display a warning. Reassignment by drag is checked in the same test: once the board is split into swimlanes by Assignee, so that issues are grouped by who holds them, dropping an issue in another person's swimlane makes that person the assignee. Both checks belong to scenario 3, "Kanban Board Drag and Drop", in `prompts/canopy/BUILD_PLAN.md`, the spec for the JIRA-like Canopy app in the archived anthropics/riv2025-long-horizon-coding-agent-demo repository.